Path B of the Common Room roi-attribution skill is an outcome-first spot check for 10 or fewer named opportunities. Its first step, which works without action logs, finds the contacts on an opportunity with a `list_objects` Contact query. The filter is a group with `target: "Object"` and the Opportunity Contact Role `cot_` id, containing a group with `target: "Object"` and the Opportunity `cot_` id, containing `stringFilter` `objectName` `eq <opp name>`. Skipping the junction object returns nothing. Several opportunities need an `or` group of these filters, since `stringListFilter` on `objectName` errors.